Customer-owned storage on its own doesn't give a Claude API organization access to organization webhooks, the beta that delivers organization events to a registered URL. An organization with only that storage feature has to request access from its Anthropic account team, as does any other organization that can't use customer-managed encryption keys. One that can use those keys has webhooks already. Both statements assume HIPAA readiness isn't enabled, since that excludes the feature. Until webhooks are turned on, requests return a `404`.